Claude Desktop on 3P is a form of Claude Desktop that IT administrators can deploy so that it uses Claude models on Google Cloud's Agent Platform, the service formerly called Vertex AI. The app can authenticate to Agent Platform in several ways. Two questions decide which one fits an organization: whether its users have Google identities, and whether it needs each user attributed individually in Cloud Audit Logs. Organizations on the Google Cloud offering that Anthropic operates follow a separate path, Claude Models on Google Cloud (Anthropic managed).